**Q: I installed Claude Code in VS Code, opened my project folder, and there's no Claude icon up top. I thought it was always supposed to be there. Did the install fail?**

Not necessarily. The Claude Code VS Code extension puts its Claude icon in two places: at the top right of the editor and in the Activity Bar on the left. The one at the top right of the editor appears while a file is open, so it isn't always there. If you've opened a folder but no file, open a file and look again.

If you still see no icon, other checks remain: workspace trust (the extension doesn't work in Restricted Mode), your VS Code version (1.94.0 or later), and conflicts with other AI extensions.